**Putting a JPEG into a user message for Claude**

To get a JPEG into a Claude API message, write the user message's `content` as a list and give the picture its own entry. That entry states the encoding (base64), the format (`image/jpeg`) and the encoded data itself. It is the block with `"type": "image"`, shown in Python by the Claude Cookbook's March 3, 2024 image tutorial. Below, `base64_string` holds the photo's bytes already converted to base64 text.

```python
message_list = [
    {
        "role": "user",
        "content": [
            {
                "type": "image",
                "source": {"type": "base64", "media_type": "image/jpeg", "data": base64_string},
            },
            {"type": "text", "text": "Write a sonnet based on this image."},
        ],
    }
]
```